**Is a second API call needed to learn the token consumption of a Claude request I just made from Node?**

No, the numbers arrive with the response. The message returned by the Anthropic TypeScript SDK has a `usage` property that reports the exact usage for that request:

```typescript
const client = new Anthropic();

const message = await client.messages.create({
  max_tokens: 1024,
  messages: [{ role: "user", content: "Hello, Claude" }],
  model: "claude-opus-5-6"
});
console.log(message.usage);
// { input_tokens: 25, output_tokens: 13 }
```

In this example output, `input_tokens` is 25 and `output_tokens` is 13. Those figures are a sample, and your own requests will report their own counts in the same two fields of `message.usage`.